An accounts clerk wants the company's browsing agent to attach receipts on a vendor's expense site, but the agent never manages to add a file. The developer who maintains it looks at the setup and finds that attachments were never enabled.

In the beta browser toolset (`browser_toolset_20260801`) of the Anthropic TypeScript SDK, `file_upload` is off by default. Turning it on takes three constructor options:

```ts
import { BetaNodeFilePolicy } from '@anthropic-ai/sdk/helpers/beta/toolsets/node';

const browser = new MyBrowser(backend, {
  configs: { file_upload: { enabled: true } },
  confirm,
  filePolicy: new BetaNodeFilePolicy({
    uploadRoots: ['/task/uploads'],
    uploadDocumentIds: ['file_011CNha8iCJcU1wXNR6q4V8w'],
    downloadDir: '/task/downloads',
  }),
});
```

`configs` enables the tool, `confirm` is the approval function asked before every call, and `filePolicy` bounds what can be attached. Within the policy, `uploadDocumentIds` names the Files API documents that the model may attach. The driver class, `MyBrowser` here, must also implement `file_upload` itself. For this tool, `confirm` should ask a person on every site.